**Q: How do I set the model, repeat count and time limit on the Claude API skill's `runner-scaffold.mjs`? I assumed I'd be editing constants in the file.**

Those are command-line options. The eval runner scaffold exposes four flags: `--variant`, `--model`, `--reps` and `--timeout-s`. A variant is one version of the app under test, stored in a directory named exactly `baseline` or `v<N>` (`v1`, `v2` and so on). The scaffold is already shaped for the hillclimb loop (`/claude-api hillclimb`), which adds variants beyond the baseline, so bringing in `v2` later takes one flag and no refactor. Avoid descriptive directory names such as `v1-better-prompt`, because the report builder silently ignores any name that doesn't match the pattern.